The Code Review Plugin from Anthropic has two firm requirements and one optional one. It needs a Git repository with GitHub integration, and it needs the GitHub CLI (`gh`) installed and authenticated. CLAUDE.md files, which hold a repository's guidelines, are optional, although they are recommended so that the plugin can check pull request changes against those guidelines.